Server-side fallback has a caveat for schemas. The beta Claude Messages API feature retries a refused request on another model inside one call, but when that request also uses structured outputs or strict tool use, the caller can receive a refusal with no further fallback attempt. The individual cases appear under "Structured outputs and strict tool use" in the documentation on server-side fallback responses.